**Recipe: build the advisor definition from per-organization settings (TypeScript)**

A consultancy deploys one code-migration agent under several organizations' Claude API accounts. Some of them meet the data retention requirement of Claude Opus 5.6 and some don't, so the definition of the advisor tool (beta) can't be a constant.

```typescript
function advisorTool(meetsRetention: boolean, ttl?: "5m" | "1h") {
  return {
    type: "advisor_20260301",
    name: "advisor",
    model: meetsRetention ? "claude-opus-5-6" : "claude-opus-5-5",
    ...(ttl ? { caching: { type: "ephemeral", ttl } } : {}),
  };
}

const requestFragment = {
  model: "claude-sonnet-5",
  tools: [advisorTool(false, "1h")],
};
```

**Which `model` changes.** Only the one inside the tool definition. That field selects the advisor, the higher-intelligence model that gives guidance. The top-level `model` is the executor, the faster and lower-cost model, and it stays `claude-sonnet-5`. Both Opus choices are valid advisors for that executor.

**Why the fallback exists.** Naming `claude-opus-5-6` as the advisor from an organization that doesn't meet its retention requirement fails with `400 invalid_request_error`, the same error as an invalid executor and advisor pairing. `claude-opus-5-5` is the model to use in that case.

**What `ttl` does.** When the caller passes a value, the function adds `caching`, an object shaped like a cache breakpoint that applies to the advisor's own prompt. Every advisor call then writes a cache entry with that lifetime, and subsequent calls in the conversation read the stable prefix. The parameter's type lists the only two accepted values.

**A detail to watch.** Calling the function with no `ttl` drops the whole `caching` field, which means no caching of the advisor prompt. The `"5m"` default belongs to `ttl` within `caching` and doesn't switch caching on.